**Q: For streamed responses, I add up the token counts from each `message_delta` event. Is that right, and what else is in those events?**

Don't add them. In beta Messages API streaming, the `input_tokens`, `cache_creation_input_tokens`, `cache_read_input_tokens` and `output_tokens` values in a `message_delta` event's `usage` are cumulative. The three input counts can also be null.

The `message_start` event carries a `BetaMessage` object in its `message` field. A `message_delta` event carries:

- `delta`, with `container`, `stop_details`, `stop_reason` and `stop_sequence`
- `usage`, the billing and rate-limit counts
- `context_management`, information about context management strategies applied during the request
- optionally `input_transformations`, the report of input blocks that failed a binding check, which requires `anthropic-beta: thinking-binding-controls-2026-08-01`